`/stakeholder-update` is one of the skills in the Product Management plugin for Claude Cowork. It generates a stakeholder update and tailors it to two things: the audience who will read it and the cadence on which it goes out. It sits in the same plugin as `/metrics-review`, the skill for reviewing and analyzing product metrics.